**How `sub` is composed in a Claude Managed Agents grant**

`sub` is the claim that names the agent in a workload authorization grant, the short-lived JWT Anthropic sends to your token endpoint (beta, available by request). Anthropic sets it and builds it from two other claims, `tenant` and `agent_id`:

```json
{
  "sub": "wimse://identity.anthropic.com/issuers/iss_abcdefghijklmnopqrstuv/agent/agent_011CYm1BLqPXpQRk5khsSXrs",
  "tenant": "iss_abcdefghijklmnopqrstuv",
  "agent_id": "agent_011CYm1BLqPXpQRk5khsSXrs"
}
```

An authorization server for Claude Managed Agents identifies an agent by `iss` and `sub` combined.